Two questions face a C# client that has lost track of a Claude Managed Agents session (beta): what state is it in, and what has happened so far? The state comes from retrieving the session, and the record of events comes from listing them page by page. A `switch` on `.Value` can use the event types it already knows from streaming, since history items share them. The first answer is `(await client.Beta.Sessions.Retrieve(session.ID)).Status`, and the second is `(await client.Beta.Sessions.Events.List(session.ID)).Paginate()`.